A backend engineer at an event-planning firm is sketching a Python script that parses a client's message, runs a date calculation, and feeds the answer into a reminder function. Hard-coding that order is getting awkward.

Tool use in the Claude API fits here. Tools are functions that Claude asks the application to run, and when a request needs several of them, Claude can first explain what it needs to do and then make the calls in sequence.

The Claude Academy course "Building with the Claude API" shows this with the request "Set a reminder for my doctors appointment. Its 177 days after Jan 1st, 2050." In that example, Claude uses `add_duration_to_datetime` to arrive at June 27, 2050, then calls `set_reminder` for 2050-06-27T00:00:00. The engineer's part is to pass each tool's schema in the tools list and route each call to its function.